Customers who get Enterprise Frontier Safeguards (EFS) through a platform aren't sent access records directly, since those records arrive in the platform's own Compliance API Activity Feed. Attribution takes up to two steps. The platform first looks for `user_profile_id`, then falls back to the message ID held in `resource_details.id` and compares it with its message log. If both are absent, no customer is identified. The records handled this way are Access Transparency records.